**Q: Building a cost estimator for resumed turns. How do I treat text from the first request once a second request continues it?**

Count it once as output, then as input on later requests where the model sees it. Resumable Messages (beta, Claude API) never counts the same output toward `output_tokens` twice, so the output side of your estimator is a plain sum across the turn's requests.

The input side is where earlier text reappears. On a resuming request, meaning a request that continues the paused turn, the earlier output that the model sees is billed as input. One more case belongs in the estimator: if a turn is refused and another model starts the refused text again, you pay for both models' output.